**Q: Are there CAISey questions that aren't about any particular household? How does the Claude for Financial Advisors plugin treat those?**

A: The plugin's `ask-caisey.md` lists three such questions for CAISey, CAIS's assistant. One asks for a fund's redemption terms: how often it redeems or repurchases, the notice period, any gate or limit, and the next window with its notice deadline. Another asks which of the advisor's clients hold a fund. The third is an education question, such as "What is an interval fund, and how do its repurchase windows work?" Since none names a household, none carries the identity request (the closing sentence asking CAISey to name the household), and each opens a thread of its own.